Default property selection in the Claude Java SDK depends on member visibility. For structured outputs, where Claude's response is JSON that follows a schema, the SDK builds that schema from a class you pass to `outputConfig(Class<T>)`. Each `public` field and each `public` getter method contributes a property, and anything non-`public` is skipped.

```java
static class Recipe {
    public String title;
    private int internalScore;
}
```

The schema derived from `Recipe` has a `title` property. It has no `internalScore` property, because that field is `private` and has no `public` getter. Jackson annotations let you override these defaults in either direction.